A developer running a lengthy code migration with an AI model watches it lose the thread partway through and repeat steps it had already finished. Is this common, she asks, and has anyone compared models on it? Scott Wu, CEO of Cognition, spoke to this in a Q&A with Anthropic. Cognition makes Devin, an AI software engineer, and routes work across multiple models. Wu said that with a lot of models, after enough time they get confused or forget what they were doing. His assessment of Claude was different: "Claude models have been ahead of the curve at being able to follow through and consistently work on a longer-running task." He listed this first among his reasons that Claude suits Devin's autonomous, long-horizon work.